**Units for session times and sizes in the Python Agent SDK**

Session timestamps in the Python Agent SDK are measured in milliseconds since epoch, not seconds, so divide by 1000 when a seconds value is needed. This applies to the modification time in `SDKSessionInfo.last_modified` and to the creation time in `SDKSessionInfo.created_at`, which may be `None`. The size of a session's file is counted in bytes, and sessions on a remote storage backend report `None` for it. That value is `SDKSessionInfo.file_size`.

```python
from claude_agent_sdk import list_sessions

for session in list_sessions(limit=1):
    modified_seconds = session.last_modified / 1000
    size_bytes = session.file_size  # None for remote storage backends
```